**Q: I'm the network engineer, not the tunnel admin. What do you need from my HTTP forward proxy for a Claude Enterprise MCP tunnel? I assume our standard size cap can stay.**

It can't stay on this connection. Whatever forward proxy product you run, it must place no size limit and no time limit on the tunnel's connection. You also need to apply the forward proxy settings that MCP tunnels require.

One more request depends on timing. If the tunnel stack is already running, hold the direct route to Anthropic open for now. A tunnel client that lacks the proxy's address still uses that route and would be cut off. Close it only after the tunnel admin reports that the client's `doctor` command, which shows how the client connects to Anthropic, has passed.